A support team lead revised a skill that drafts replies to customer tickets, and the revised version came out ahead of the old one in testing. Knowing the winner wasn't enough for him. Before making further edits, he wanted to understand the reason for the win.

In Anthropic's skill-creator skill, that question belongs to `agents/analyzer.md`. The file describes how to analyze why one version beat another. It is kept in the skill's `agents/` directory in the `anthropics/claude-plugins-official` GitHub repository, alongside the other instructions for specialized subagents.

Its job differs from those of the two files next to it. `agents/grader.md` covers evaluating assertions against outputs, and `agents/comparator.md` covers blind A/B comparison between two outputs. The analyzer file covers the explanation of a result. SKILL.md tells Claude to read it when the analyzing subagent needs to be spawned.